**Claude Mythos 5.2 and Claude Mythos 5.1 rates side by side**

Claude Mythos 5.2 has lower input, output, and prompt cache read prices than Claude Mythos 5.1. All figures are USD per million tokens:

| Token type | Claude Mythos 5.1 | Claude Mythos 5.2 |
|---|---|---|
| Input | $10 | $8 |
| Output | $50 | $40 |
| Prompt cache read | $0.25 | $0.20 |

Cache read prices differ by model, so the last row applies to these two models only.